**Setting up an environment that can find a repo's skills**

Skills stored in a GitHub repository reach a Claude Managed Agents agent only when the session runs somewhere that clones the repository. Self-hosted sandboxes don't, so the environment must be Anthropic-hosted. With the Python SDK and an `anthropic.Anthropic()` client named `client`:

```python
config = {"type": "anthropic_cloud", "networking": {"type": "unrestricted"}}
env = client.beta.environments.create(
    name="repo-skills-demo",
    config=config,
    betas=["managed-agents-2026-04-01"],
)
```

This creates `repo-skills-demo` with unrestricted networking. The hosting choice is the `anthropic_cloud` type passed to the beta method `client.beta.environments.create`.